**Screen reader mode in the Claude Code CLI**

Screen reader mode is an option in Claude Code, Anthropic's command-line coding tool, that brings the interface back to the basic terminal experience. With it on, output is plain text in sequential order, with labels and cues added and visual embellishments left out. The mode requires Claude Code version 2.1.181 or later, and one way to start it is to run `claude --ax-screen-reader`.